Content-strategy, a skill in Anthropic's Small Business plugin, has Claude identify four groups in the sales data. These are the top 3–5 performers by the owner's chosen metric, the bottom 3–5 slow movers to consider holding or repositioning, items trending up (gaining momentum in the last 30 days), and items trending down (losing momentum). When there is less than 3 months of data, the skill falls back to industry seasonality benchmarks for the business's category, such as retail, services or e-commerce.